**Adding Claude to a repository without `/install-github-app`**

A repository admin who doesn't run Claude Code locally, whose `/install-github-app` run failed, or who wants full control of the workflow files can connect Claude to GitHub by hand. The admin puts the Claude GitHub App from github.com/apps/claude on the repository, stores a secret for authentication, and places a workflow file under `.github/workflows/`. An `@claude` mention in a comment on an issue or a pull request then checks the result. This path is called manual setup of the Claude Code GitHub Action.